A "Fix it" button was on the roadmap for a catering marketplace's admin console: one click would correct a weak Claude setting or mark it as reviewed, all through code.

Neither action is possible through Security posture, the claude.ai page that compares an organization's Claude settings with Anthropic's recommended controls. The page reports on settings and never changes them. The Compliance API's access to it is read access, covering recorded changes, current results, and attestations, which are people's recorded statements of how the organization stands on a control. The API cannot create an attestation.

What the console can do is display each control's result and direct the reviewer to claude.ai. There, under Organization settings, someone who is allowed to attest opens Security posture and records the attestation by hand. The Activity Feed then records an activity that the console can read.